Which access groups are old, and which were changed recently? Martin, an operations manager at an architecture practice, asks this while tidying up the firm's Anthropic organization, and the script he is writing needs to know the date format in advance.

The `anthropic_rbac_groups` data source in the Anthropic Terraform provider (public beta) gives two time attributes for every RBAC Group in its `items` list. `created_at` records when the group was created, and `updated_at` records when it was last updated. Both are read-only strings holding RFC 3339 timestamps, so Martin's script parses them as RFC 3339 text, not as numbers.

```hcl
data "anthropic_rbac_groups" "all" {}

output "group_dates" {
  value = { for g in data.anthropic_rbac_groups.all.items : g.id => [g.created_at, g.updated_at] }
}
```